`tunnel.id` in the `values.yaml` of Anthropic's MCP tunnel Helm chart (Claude Platform, research preview) selects the tunnel that the deployment attaches to. With programmatic access, meaning authentication through Workload Identity Federation, an empty string tells the setup hook to create a tunnel during install. A tunnel ID of the form `tnl_...` attaches to that Console-created tunnel.

```yaml
tunnel:
  id: ""
```